Most of the TypeScript in a gym's class-booking assistant has nothing to do with gyms. It checks the arguments Claude passes to the booking function, dispatches the call, returns the result, and repeats until the conversation can move on.

Tool helpers in the Claude TypeScript SDK cover that plumbing. They launched in beta on September 17, 2025, for the Python and TypeScript SDKs, to simplify tool creation and execution. Two parts apply here. Type-safe input validation takes over from the hand-written argument checks, and the tool runner provides automated tool handling in conversations, replacing the custom dispatch loop. The developer defines the booking tool with the helpers and lets the tool runner handle the calls. The September 17 launch was a beta and named only the Python and TypeScript SDKs.